"Does this mean the numbers are actually wrong, or only that the file is untidy?" A controller asks this after receiving an audit of her company's forecast workbook, where three rows carry the highest severity label.

In the audit-xls skill, found in the earnings-reviewer plugin of Anthropic's GitHub repository anthropics/financial-services, the label Critical means wrong output. The skill gives Claude three examples: the balance sheet doesn't balance, a formula is broken, or cash doesn't tie. A balance sheet balances when Total Assets = Total Liabilities + Equity in every period. Cash ties when ending cash on the cash flow statement equals cash on the balance sheet in every period.

So the controller's three Critical rows say that the workbook is producing incorrect results. Problems that are only risky are graded Warning, and matters of style or best practice are graded Info.